To judge how much a problem matters to someone in a user interview, an analyst can check four things: whether they speak with frustration, excitement or resignation; how often they run into the issue; how much effort they put into working around it; and what the consequence is when things go wrong. Anthropic's synthesize-research skill groups these four as "signals of intensity". The skill ships in the product-management plugin in the GitHub repository anthropics/knowledge-work-plugins.